**Turning a trained scVI model into a reusable scANVI reference**

A saved reference model that can later label query cells is the goal of this stage of label transfer in the scvi-tools skill (bio-research plugin, Anthropic's knowledge-work-plugins repository). It is reached by training scANVI and writing the model to a directory:

```python
scanvi_ref.train(max_epochs=50)
scanvi_ref.save("scanvi_reference_model/")
```

The model `scanvi_ref` takes its starting point from `scvi_ref`, the scVI model already trained on the reference atlas, and it is given `cell_type` as its labels key and `Unknown` as its unlabeled category. The call that creates it is `scvi.model.SCANVI.from_scvi_model(scvi_ref, labels_key="cell_type", unlabeled_category="Unknown")`.